**Questions and answers: when Claude for iOS doesn't act on your apps**

*I asked for help with my schedule, but the Claude iOS app never offered to use my apps. Why?*
Claude suggests these features automatically when it determines they would help. If nothing is offered, try three fixes. Update to the latest version of the app from the App Store. Make the request more specific, for example "Remind me to call the dentist tomorrow at 2 PM." Then restart Claude for iOS and try again.

*Claude needs access to an app, but no permission prompt shows up. What should I check?*
Confirm that the app Claude needs permission for is installed and set up on your phone. Look over the iOS system permissions in Settings > Privacy & Security, and make sure Claude for iOS has the necessary permissions enabled.

*Where do I see what Claude is allowed to use?*
Go to Settings > Claude on the device, at any time. Permissions such as Location, Calendar and Reminders are listed there. Tap one to switch between "While Using App" and "Ask next time"; choosing "Never" removes it. The location tool isn't currently available to members of Team or Enterprise plans.

*A feature works differently on my phone than on a friend's. Is something broken?*
Not necessarily, because some features may vary with the iOS version. Your iOS apps may also format content slightly differently than Claude does, and you can always edit it in the destination app before sending or saving.